The `start` skill of Anthropic's bio-research plugin gives Claude a fixed sequence for orienting a biological researcher. Its steps, to be followed in order, are:

1. Display a welcome message.
2. Check which MCP servers (the plugin's data source and tool connections) are connected.
3. List the analysis skills available in the plugin.
4. Mention the optional binary MCP servers that are installed separately.
5. Ask the researcher how it can help.